Claude Opus 4.8 tends to spawn fewer subagents by default. A subagent is a separate agent to which the model hands part of a task. The behavior is steerable through prompting: give explicit guidance about when subagents are desirable. A toy example for a coding use case:

```text
Do not spawn a subagent for work you can complete directly in a single response (e.g. refactoring a function you can already see).

Spawn multiple subagents in the same turn when fanning out across items or reading multiple files.
```